Go's check of a module against `sum.golang.org` can be switched off per host, which is how a Claude Managed Agents (beta) sandbox with `limited` networking gets past the 404 that the service returns for modules it does not fully serve. Since that verification is then gone, only trusted hosts should be exempted. The two settings with this effect are `GONOSUMDB` and `GOPRIVATE`.